Getting future runs to follow a team's own standards takes a few minutes of conversation in Claude Cowork. After finishing a task such as an intercompany reconciliation, the user can send:

```
Make what we've done in this task so far into a skill, or edit the /journal-entry skill with my feedback.
```

The result is either a new skill built from the finished work or a customized version of the Finance plugin's `/journal-entry`, since plugin skills in Cowork are meant as starting points.